Priya, an engineering lead at a payroll company, is uneasy about letting an AI grade its own work. If Claude rebuilt the code and Claude also reports that 412 tests passed, what stops that number from simply being written down?

The code-modernization plugin for Claude Code answers this in its `modernize-verify` command, which checks modernized code against the legacy. Claude does not decide the verdict. A script computes it, using fixed rules that are written into the output, and the script counts tests only from files it parses itself. Because a typed number carries no weight, the command instructs Claude to keep the result file or the raw log of every test run and of every canary run (a run against a deliberately broken line), and never to type a count into `test-runs.json`. Priya can therefore trace each counted test back to a saved file.